Back from a week of leave, Dmitri powers on his workstation and hopes to pick up the Claude Code work he left open. He is greeted by a message of this form, where N is the number of sessions:

```
N sessions ended while this machine was offline — the environment was cleaned up on the server and can't be resumed.
```

He restarts the machine twice and checks his connection, thinking the sessions will reappear once everything syncs.

They won't. The message means those sessions ended during the time the machine was offline, and their server-side environment is gone. Claude Code groups the message with its network errors, but being online again doesn't bring the environment back, so those sessions cannot be resumed. Dmitri stops trying to recover them and continues his work in a new session.